**Edits begin before anyone can object**

An online shop's theme editor includes a Claude Opus 5.6 coding agent. Merchants complain that it starts running tools on their templates with no word about its intentions. In agentic coding, Claude Opus 5.6 can call tools before stating a plan, and an addition to the system prompt changes that order:

```text
Before you start, tell the user in a sentence or two what you plan to do. While you work, give the user a short update alongside your next tool call whenever you start a major new part of the work, change your plan, or launch something slow.
```

In Anthropic's testing, Claude Opus 5.6 then reliably shared its plan first, at about 10 percent more output tokens. The developer rolls the text out to new conversations only, since editing a system prompt mid-conversation can return a 400 error.